**My claude.ai export includes my memory, so the import into Claude Desktop on 3P restores it, right? And my instructions and skills too?**

No. An export does contain your memory, but the import into Claude Desktop on 3P (Claude Desktop on a third-party provider) brings over chats and projects, not memory. When leaving Claude Enterprise, plan to move all three by hand:

- **Memory:** copy it over yourself.
- **Personal instructions:** copy the text from Instructions for Claude in claude.ai settings. The newer Settings layout calls it Instructions.
- **Skills you built:** download them from Customize > Skills.

Admins can share skills with everyone through a plugin marketplace.